Parsing rules are due tomorrow for a fitness-tracker company's log pipeline, and the engineer writing them has guessed at the field names for security sign-off records coming from Claude Platform. The guessed names match nothing.

The real shape comes from the Compliance API Activity Feed. Its response has a `data` array, and every element of that array is one activity. A Security posture activity, of type `org_security_control_attestation_updated`, has fields such as `id`, `type`, `created_at`, `organization_id`, `organization_uuid`, `actor`, `control`, `action` and `status`:

```json
{
  "id": "activity_01Hq7ZtYc4Vb2NmKx8RsPd3W",
  "type": "org_security_control_attestation_updated",
  "created_at": "2026-10-20T15:04:00.220114Z",
  "organization_id": "org_01JuY4bkwkH1x4PodBJaWmh2",
  "organization_uuid": "91012d09-e48b-438e-a489-1bebfd8fa6f9",
  "actor": {
    "type": "user_actor",
    "email_address": "priya@example.com",
    "user_id": "user_01WxYzAbCdEfGhJkMnPqRsTu",
    "ip_address": "192.0.2.34",
    "user_agent": "Mozilla/5.0..."
  },
  "control": "directory_sync_enabled",
  "action": "attested",
  "status": "accepted_risk"
}
```

The parser should emit one event per element. These are not the only fields or values: the Security posture events reference lists more.